`2026-10-21` is a Claude API version under which `temperature`, `top_p` and `top_k` are rejected whatever model the request names. That sets the limit of the `extra_body` workaround in the `anthropic` Python SDK, which merges a dict into the request JSON and so can carry a sampling value. The technique suits only code sending `2023-06-01`, where the three parameters still exist and each model determines whether it honours them.

```python
# Usable on 2023-06-01 with an accepting model; rejected on 2026-10-21
client.messages.create(..., model="claude-sonnet-4-6", extra_body={"temperature": 0.2})
```